`https://zoom.us/oauth/devicecode` is the endpoint that a device calls first in Zoom's Device Authorization Flow, the OAuth flow for devices without a browser. The call is a POST carrying `client_id` in an `application/x-www-form-urlencoded` body. The example in the partner-built Zoom plugin (anthropics/knowledge-work-plugins) sets only the content type and sends no Authorization header:

```javascript
const axios = require('axios');
const qs = require('query-string');

const response = await axios.post(
  'https://zoom.us/oauth/devicecode',
  qs.stringify({
    client_id: process.env.ZOOM_CLIENT_ID
  }),
  {
    headers: {
      'Content-Type': 'application/x-www-form-urlencoded'
    }
  }
);
```